**A safe default for an open-source journaling app**

The maintainer of a self-hosted journaling companion can't know which provider each user will connect. Long entries get summarized while the user keeps writing, and the default model should qualify wherever the app is installed.

That summarizing is background compaction, a beta on the Messages API enabled by `compact-2026-09-04`, in which a separate request condenses older messages as the conversation continues. Six models are listed for it on every supported platform: Claude Opus 5.5, Opus 5, Opus 4.8, Sonnet 5.5, Sonnet 5 and Haiku 5.5. Those platforms are the Claude API, Amazon Bedrock, Amazon Bedrock (bedrock-runtime), Claude Platform on AWS, Claude Models on Google Cloud (Google managed), Microsoft Foundry (hosted on Anthropic) and Microsoft Foundry (hosted on Azure). Any other model, such as Claude Sonnet 5.6, is missing from at least one list. On bedrock-runtime the beta travels in the InvokeModel request body.